**Turning on the secure sign-in form and the CAPTCHA card**

The secure sign-in form and the CAPTCHA card in Claude Desktop on third-party (3P), version 20.3155.0 or later, have no settings of their own. Both arrive with the built-in browser. The form takes a password or one-time code from the user, and the card names a site that asks whether the user is human. If Claude in Chrome, Anthropic's browser extension, is also on, Claude can show the secure sign-in form for a site in the user's own browser as well. That works once the user's extension is a version that supports the form.